Picture a user turn that ended with "queue position: 7" when it was sent to the Claude API. By the next request the position is 4, and the old value is stale. The right move is to leave the 7 in the history untouched and append the new position to the newest user turn. Stripping or correcting the old text would change bytes that are already cached, and everything following them would be written again. The rule at work is the byte-exact prefix match that Claude prompt caching uses.